# How to Propose a Custom Impact Metric with the Scientific Problem Selection Skill

Anthropic's bio-research plugin, in the knowledge-work-plugins GitHub repository, contains a scientific-problem-selection skill. Its reference "Skill 3: Optimization Function Selection" helps scientists decide how a project's impact should be judged. It offers three standard frameworks (basic science, technology development and invention), each scored on two axes. Phase 4 covers what to do when none of the three fits.

**First, check that a custom metric is warranted.** The reference lists four situations:

- The work addresses a specific underserved need.
- Standard metrics miss the work's core value proposition.
- The area is emerging and has no established norms.
- The work crosses traditional boundaries.

**Next, look at the examples.** Four are given:

- Frugal science counts how many children in low/middle-income countries gain access to microscopy.
- Neglected disease work measures quality-adjusted life years saved per $100 invested.
- Sustainability multiplies tons of CO₂ equivalent prevented by cost-effectiveness.
- Equity multiplies the reduction in a disparity metric by the number of people affected.

**Then make the proposal in four steps.**

1. Explain why standard metrics are insufficient for the project.
2. Define the proposed metric clearly.
3. Provide a value creation index, meaning a pair of axes on which the project's value is assessed.
4. Show how the project scores on those two axes.

The third step gives a custom metric the same two-axis shape as the standard frameworks. The sustainability and equity examples are already written as one quantity multiplied by another.